Anthropic's recommended starting point for a COBOL modernization is a single component or workflow that has clear boundaries and moderate complexity. The team uses AI to analyze and document it thoroughly, plans the modernization with its engineers, implements incrementally with testing at each step, and validates carefully. According to Anthropic, beginning this way builds organizational confidence and surfaces the adjustments an organization's systems need. The company also says its overall approach works for COBOL systems of any size.